**Q: Moneytree plugin for Claude: anything for investors?**

There is. The Claude marketplace listing for Moneytree includes a point titled "Make the most of your investments", which describes two steps. First, you see how your portfolio is performing. Then you explore how rebalancing, meaning a change to the mix of what you hold, could change your risk and return. The listing words that second step as exploration of what could change. Among the plugin's tools is one named `list-investments`. As with the rest of the financial data that Moneytree brings to Claude, you explore it through conversation.